From 675 tokens down to 285: that is the spread of automatic overhead when a Claude API request supplies a tool and sets `tool_choice` to `auto` or `none`. Claude Opus 4.7 takes 675. Opus 4.6 and Sonnet 4.6 take 497, while Opus 4.5, Sonnet 4.5 and Haiku 4.5 take 496. Sonnet 5 needs 354, and Opus 4.1, Opus 4 and Sonnet 4 need 313. Opus 4.8 uses 290; Opus 5.5, Opus 5, Sonnet 5.5 and Haiku 5.5 use 286; Opus 5.6 and Sonnet 5.6 use 285. The overhead is the tool use system prompt.